**If I turn on Claude's memory tool, where do the files end up? Does Anthropic host them for me?**

No, you host them. The memory tool on the Claude API (type `memory_20250818`) is client-side: Claude issues tool calls that refer to files under the `/memories` directory, and your application carries them out against storage that you control. In the Python SDK you declare it in the request like this:

```python
tools=[{"type": "memory_20250818", "name": "memory"}]
```

Because your code touches the storage, it must always validate the paths that Claude sends before acting on them. This check prevents directory traversal attacks, in which a path reaches outside the intended directory. The Claude Cookbook memory tutorial (for Claude Sonnet 4.6, dated May 22, 2025) described memory as a beta feature.